How sharp do the screenshots need to be? The question comes up at a car-wash chain, where an overnight agent copies each site's sales totals out of an old point-of-sale program. It runs for sixty locations, so the owner watches the bill closely.

The agent relies on computer use with Claude Opus 4.8, meaning that the model works the desktop from screen images. Anthropic's internal testing of computer use shows that 1080p images give a good balance of performance and cost, which makes 1080p the natural baseline. For particularly cost-sensitive workloads like this one, 720p and 1366×768 are cheaper options that still perform strongly.

None of the three is guaranteed to be ideal for this program's small digits. The developer should run the same nightly job at each resolution, compare the copied totals and the cost, and keep the setting that suits the use case.